# What you can't do here, and what to do instead

Claude Models on Google Cloud (Anthropic managed) blocks or leaves open a handful of things that developers reach for. Some have a substitute and some don't.

**Run `ant beta:worker` or an SDK worker helper.** Neither is supported for self-hosted sandboxes, which are in beta here. Write the worker yourself against the Environments Work endpoints, and have it authenticate with Google Cloud credentials rather than an environment key.

**Use a memory store from a self-hosted sandbox session.** Those sessions can't.

**Use an MCP tunnel.** The status is a plain "not supported", so testing won't change the answer.

**Send `computer_20251124` to certain models.** Claude Opus 5.6, Claude Sonnet 5.6, Claude Fable 5.2 and Claude Mythos 5.2 reject it. The two 5.2 models do so everywhere but Amazon Bedrock. Switch to `computer_toolset_20260801`. Computer use itself works here, though other version and model pairings are unconfirmed.

**Count on deleting a user profile.** Create, retrieve, list and update are available. Delete isn't listed in the docs for this platform, so don't design a flow that assumes it.

**Call user profiles from an old SDK client.** These fail:

- Python, Go or Ruby below 2.3.0
- Java below 3.3.0
- PHP below 1.3.0
- TypeScript `@anthropic-ai/google-cloud-sdk` below 1.1.1
- C# `Anthropic.GoogleCloud` below 1.0.1

Install the latest client, or direct the calls to the organization-level base URL.